A product manager, Grace, receives two accuracy claims for competing ticket-sorting prompts. One developer tried his prompt on last week's tickets, the other used a different batch, and both judged correctness by eye. The numbers cannot be compared.

The Promptfoo evaluation in the Claude Cookbook classification guide shows a fairer design. Promptfoo is an open-source toolkit that automates LLM prompt testing. In the guide, every configuration runs on the same 68-example test set, which keeps the comparison fair. Each prediction is also checked automatically against its ground truth label, the known correct category, and marked pass or fail.

Grace can ask her developers for the same two things: one shared labeled test set and automated pass/fail checking. The guide adds that production systems should evaluate on hundreds or thousands of examples, more than its 68.